**Stopping a tool call before it happens in Claude Code**

To keep Claude Code from carrying out an action such as pushing to main, the check has to run ahead of the tool call. Once the tool has executed, blocking comes too late. Claude Code hooks, which are deterministic code tied to fixed points in the agentic loop, include an event placed at exactly that earlier moment. Its name is PreToolUse, and its ability to stop something before it happens is why it serves as the primitive for enforcement.